**Q: For prior-art searches in Claude, Harvey is the connector to use, isn't it?**

A: The patent-focused one is Solve Intelligence. In Anthropic's article "Claude for the legal industry," both appear as MCP connectors under legal AI assistants, with different jobs. Solve Intelligence connects Claude to patent and non-patent literature, legal texts, SEP technical standards and the open web for prior-art search, claim mapping and patent drafting. Harvey brings its legal intelligence into Claude, supporting general legal inquiries, analysis over Vault projects, and research questions for select knowledge sources. Harvey's research support is described as covering those select sources only.